**Taking someone out of one Claude Console Workspace only**

To end a person's membership in a single Claude Console Workspace while keeping them in the organization, check the Workspace dropdown first. On platform.claude.com/settings/members, select the Workspace in question; leaving the dropdown on "All" means the removal applies to the whole organization. Next, open the three-dot "More actions" menu on that person's row, select "Remove member", and confirm with "Remove". This does not work for organization members who hold the Admin or Billing role.